**Claude won't respond in a shared Slack channel and I have a deadline. What's the quickest workaround?**

Move the conversation. Whether the channel is a Slack Connect channel (shared with another company) or one shared across workspaces in your Enterprise Grid, take the request to an internal channel that belongs to a single workspace, or to a DM, and mention Claude there.

For a Slack Connect channel, you can also ask your admin to turn Claude Tag on in it. One exception applies: if a notice only you can see begins "Claude can't work with you in this conversation: it couldn't confirm", ask your admin to check the causes of that notice instead.